A climbing gym's route-setting assistant went through a rollback on Tuesday and a backup check on Friday, and the disk now carries two extra databases. The assistant runs on self-hosted Claude Managed Agents with Docker Compose, where both are removed through the `postgres` container.

The `_restored` database left by the backup test can go right after the test:

```bash
docker compose exec -T postgres sh -c 'psql -U "$POSTGRES_USER" -d postgres -c "DROP DATABASE ${POSTGRES_DB}_restored"'
```

The `_upgraded` database left by the restore is dropped from the old Compose directory:

```bash
docker compose exec -T postgres sh -c 'psql -U "$POSTGRES_USER" -d postgres -c "DROP DATABASE ${POSTGRES_DB}_upgraded"'
```

Hold off on the second command. That database keeps what clients wrote between the backup and the restore, and dropping it loses those records permanently. Run it only when you're sure that the gym doesn't need them.